**When custom tools gained every permission policy**

Developers who want a server-side check on calls to the tools their own app runs got that option on December 9, 2026. On that date Anthropic announced, as a beta, that a custom tool in Claude Managed Agents can use any of the permission policies, with `auto` among them. The announcement appeared in the Claude changelog under the title "Auto mode for custom tools."